CMEK side effects on a Claude Platform workspace outlast the setup, because attaching a customer-managed key (your own key, used by Anthropic to encrypt your data) is permanent. The attachment can turn on Access Transparency for the workspace, and Access Transparency can't be turned off. The workspace also loses the option of switching to **Legacy ZDR**. Some features are turned off by the key as well, and Anthropic recommends reading "What changes with a key" in the customer-managed encryption keys guide before you attach it.